**What `ttlMs` promises and what it does not**

In the Model Context Protocol (MCP) proposal SEP-2549 (created 2026-04-09, Final), `ttlMs` is a time-to-live in milliseconds that serves as a freshness estimate. It is not a guarantee. A server MAY change the underlying list before the TTL runs out. When a server makes such an early change and has advertised the `listChanged` capability, which says that it announces list changes, it SHOULD send the corresponding notification, such as `notifications/tools/list_changed` for tools. The current MCP specification, not the finalized SEP, is the authoritative statement of these rules.